A runbook at a comic-book subscription service opens with "Step 1: kill the containers." Its author reasoned that nothing running means nothing to attack.

For a compromised MCP tunnel in Claude Enterprise, that order is dangerous. If the company stops its own tunnel stack first, an attacker's tunnel client could be the only one still connected. The Owner must archive the tunnel, which closes its connections, before the engineer runs any stop command.

The timing has a second half: once the Owner has archived the tunnel, the engineer stops the stack immediately. The stop commands cut open calls, and that is expected. A corrected runbook has the engineer save logs for 1 minute at most, wait for word that the tunnel is archived, and then stop the stack in each cluster and host.